The `tres-upload-tx-header-validation` skill in the TRES Finance plugin for Claude Code sets rules for the 17 header names of a bulk transaction upload CSV. The names must be used verbatim, with exact spelling, spacing and title case, because they are display names and not field keys. They must also stay in this order, which fills columns A to Q:

```
Year,Month,Day,Time,Organizational Wallet,Participating Wallet,Network,Direction,Financial Action,Asset Identifier,Amount,Fiat Value,Fiat Currency,Transaction Hash,Transfer ID,Function Name,Method ID
```